Dmitri keeps a spreadsheet mapping each of his agent memory containers to a client account and an environment. He would rather have those labels travel with the containers themselves.

The `metadata` parameter of a memory store does this in the Managed Agents beta of the Claude API on Amazon Bedrock. It is an optional map of string keys to string values, meant for the caller's own use, sent with `POST /anthropic/v1/memory_stores`:

```json
{
  "name": "Client Notes",
  "metadata": {"account": "north-region", "env": "staging"}
}
```

Three limits apply: at most 16 pairs per store, keys of up to 64 characters, and values of up to 512 characters. Since values are strings, Dmitri sends a numeric account number in quotes. The pairs come back in the `metadata` field of the returned store object.